**When Claude Code reads `.worktreeinclude`**

`.worktreeinclude`, the file that lists gitignored files to copy from the main repository into new worktrees, is read when Claude creates a git worktree in Claude Code. Three routes to a worktree trigger the read: the `--worktree` flag, the `EnterWorktree` tool, and a subagent that uses this setting:

```yaml
isolation: worktree
```